**What counts as "content" for `max_content_bytes` on an Anthropic telemetry destination?**

Content means model prompts and responses, and tool inputs and outputs. That is the definition that the Anthropic Terraform provider gives for `items.traces.max_content_bytes` in its `anthropic_telemetry_destinations` data source. The attribute is the most bytes of this content that one exported span can contain, so it concerns tool inputs and outputs as well as the prompts sent to a model and the responses that come back. When the content is longer than the limit, the API shortens it to that size before it delivers the span. If the attribute is `null`, only the API's maximum applies.